**Making a URL fetchable for a Managed Agents agent**

To have an agent in Claude Managed Agents read a specific web page, write the address into the text of a `user.message` event. That step is needed because the agent's fetching is limited to URLs the session has already shown, a safeguard that lowers the risk of data exfiltration. An address also counts once it turns up in a `web_search` result or inside a previously fetched page. The tool that follows this rule, since October 7, 2026, is `web_fetch`.